A single skill's activity on a given day is described separately for different products in the Claude organization Analytics API. Cowork activity is found in `AnalyticsSkillCoworkMetrics`, Claude Code activity in `AnalyticsSkillClaudeCodeMetrics`, and Claude.ai activity in `AnalyticsSkillChatMetrics`. For per-skill daily activity data in general, the API defines the object named `AnalyticsSkillActivity`.